Someone who has a file, for example a PNG or JPEG, and wants to know whether it holds Claude-issued provenance metadata can check it at no cost. The mark to look for is a Content Credential (C2PA), and the tool that looks for it is the Claude Content Checker. A missing credential doesn't rule out Claude, since format conversion, re-saving, or screenshots can strip a file's metadata.